A newsroom intern named Devin wires Claude into a small internal helper and asks it who won this morning's council vote. No useful answer comes back, and he suspects a broken configuration.

Nothing is broken. By default, with no tools, Claude knows only the information in its training data. It cannot access current events, real-time data, or external systems, so a vote from a few hours ago is out of its reach.

The remedy is tool use, a structured way for Claude to request fresh information and receive it from the application. Devin's helper would send the question together with instructions on how to get extra data. Claude would ask for the vote result, Devin's server would fetch it from an external API or database, and Claude would write its answer once that data came back.